`/ip-clause-review`, an ip-legal skill in Anthropic's claude-for-legal repository, asks whether terminating an agreement pulls the license back or whether a paid-up license survives termination. It treats either outcome as defensible; what must be checked is whether the result matches intent. The skill also directs Claude to compare the IP allocation in the agreement with any related statement of work (SOW), order form or side letter and to flag conflicts.